`claude ultrareview` is the Claude Code subcommand that starts an ultrareview (a research preview cloud code review) from CI or a script, with no interactive session. It launches the same review as `/code-review ultra`, blocks until the remote review finishes, and prints the findings to stdout. Progress messages go to stderr, which keeps stdout parseable. Its authentication and usage-credits requirements are identical to those of `/code-review ultra`.

```bash
claude ultrareview
```